**Where to deploy `sshHostAllowlist`**

`sshHostAllowlist`, the managed setting that limits the hosts Claude Desktop SSH sessions can connect to, has specific placement rules. If you deliver server-managed settings, set the same list there and on each computer. Without server-managed settings, Desktop reads the key from one managed source by default. Desktop doesn't read the key from a policy helper, so set it in the policy or file that names the helper.